**Q: How does a customer get started with Claude via AWS AI Factories? Is it offered everywhere?**

A: It is available in approved geographies, so location determines whether a customer can use it. The starting point Anthropic gives is a conversation with the customer's Anthropic account team. Anthropic directs customers to contact that team about using Claude via AWS AI Factories for workloads where regulatory, security, or data sovereignty rules require data to stay in their data center. The offering itself runs Claude on premises on a dedicated deployment that AWS builds and operates, with the customer providing the data center space, power, and cooling.